# Reading one CEL condition piece by piece

A federation rule in Workload Identity Federation (WIF) uses its `match` block to decide whether Anthropic accepts an incoming JWT. One of the available matchers, `condition`, holds a Common Expression Language (CEL) expression that has to evaluate to `true`. Consider this one:

```text
claims.sub.startsWith("repo:acme-corp/") && claims.ref in ["refs/heads/main", "refs/heads/release"]
```

**`claims`** is the single variable that the expression can read. It is a map holding the complete decoded claim set of the JWT, and any nested object appears as a nested map.

**`claims.sub.startsWith("repo:acme-corp/")`** tests the beginning of the subject. A `sub` of `repo:acme-corp/billing` passes, and `repo:other-org/billing` fails.

**`&&`** requires both halves to hold.

**`claims.ref in [...]`** limits the `ref` claim to two values. A token whose `ref` is `refs/heads/develop` makes the expression `false`, whatever its subject says.

A `true` result is necessary but may not be sufficient. Anthropic accepts the JWT only when every populated matcher in the block is satisfied, so a `claims` matcher set next to this condition must pass as well. A `match` block containing no matchers is rejected.

The expression is also a security boundary. If someone deleted the `ref` half, tokens from every branch would qualify, and the rule would grant broader access than its author intended. For that reason, use the static matchers whenever they can express the constraint. A rule for `refs/heads/main` alone needs no CEL, since the `claims` matcher maps a top-level claim name to one exact string:

```json
"match": {
  "subject_prefix": "repo:acme-corp/*",
  "claims": { "ref": "refs/heads/main" }
}
```

CEL is the tool for claims that are nested, numeric, boolean, lists or maps.